A developer on a real-estate listing writer has the web address that vouches for the company's Idira tokens. The next goal is to have Anthropic trust that address and find its public keys.

On Claude Platform this is a federation issuer, part of Workload Identity Federation. For Idira Secure Workload Access (SWA), register the trust domain's issuer URL in `discovery` mode:

```json
{
  "name": "swa-prod",
  "issuer_url": "https://acme.secretsmgr.cyberark.cloud/api/swa/trust-domains/prod.example.com",
  "jwks": { "type": "discovery" }
}
```

Replace `acme` with the tenant subdomain and `prod.example.com` with the trust domain name. The `issuer_url` is the trust domain's `oidc_discovery_url` without the trailing `/.well-known/openid-configuration`. The values are the same in the Claude Console's **Connect workload** wizard (under **Custom OIDC**) and in the Admin API. A federation rule then refers to this issuer through its `issuer_id`.